# Buckets and rows: two shapes for Claude Enterprise usage data

Claude Enterprise organizations can read usage and cost over time from two families of endpoints under `/v1/organizations/analytics/`. The Claude Enterprise Analytics API's `usage_report` and `cost_report` (along with `user_usage_report` and `user_cost_report`) are legacy, though still supported. The Usage and Cost Analytics API, in beta, offers `/analytics/usage` and `/analytics/cost` as the migration target. The two differ most in their basic unit.

In the legacy bucketed reports, that unit is the time bucket. Buckets arrive oldest first, quiet periods appear as empty buckets, and no bucket holds more than its top 100 groups. Page size, set by `limit`, is a number of buckets. The width comes from `bucket_width`, which is `1d` when omitted.

The newer API makes the row its unit. A row exists for each combination that has data, and it states its own period through `starting_at` and `ending_at`. Dimensions sit in `group`, metrics sit in `usage` or `cost`, `order_by` decides the ranking, and `limit` is a number of rows. Bucketing is optional and is requested through `time_bucket_width`, which uses the same values as the old parameter. Using it requires `ending_at`, and `1m` buckets are capped at 24 hours per request, where the legacy reports allowed an open `ending_at` and up to 31 days.

This Python call asks for daily cost across seven dimensions at once:

```python
client = anthropic.Anthropic()

rows = client.beta.organization.analytics.cost.list(
    starting_at="2026-09-01T00:00:00Z",
    ending_at="2026-09-08T00:00:00Z",
    time_bucket_width="1d",
    group_by=["workspace_id", "model", "service_tier", "context_window",
              "inference_geo", "cost_type", "token_type"],
    limit=1000,
)

for row in rows:
    print(row.starting_at, row.group.model, row.group.token_type, row.cost.amount)
```

For Claude Enterprise organizations `workspace_id` comes back as `null`, so that dimension is informative for Claude Console organizations.